With a pilot project over, an IT administrator must remove a coding agent from the company's AWS account entirely. It was deployed from Anthropic's archived riv2025-long-horizon-coding-agent-demo repository, built for the AWS re:Invent 2025 demo. The infrastructure README's full cleanup carries a warning, "This deletes all data!", and runs in three steps. He first backs up EFS, the persistent file storage, if needed, and then destroys the stack.

```bash
# 1. Backup EFS if needed
aws backup start-backup-job \
  --backup-vault-name <VaultName> \
  --resource-arn <EfsArn>

# 2. Destroy stack
cdk destroy
```

The third step is manual cleanup, done if needed. He empties the ECR repository that stores the container images, and he deletes EFS by hand if it has a RETAIN policy, the removal protection recommended for production.